**Three requests, three spending outcomes: a comparison for `/claude-api latency-optimize`**

`/claude-api latency-optimize` is a subcommand for cutting the wait in software that calls the Claude API. The wording that follows it determines how much money may be spent and on what. All three requests below begin with the same unbilled work: reading the API-calling code and any timing logs to learn what users wait on and which part of the task consumes the time. That profile, the options and the proposed diffs need no eval.

**Request A: the subcommand alone.** The result is the profile plus two or three fitting changes, each described with its risks, and nothing is edited. Measuring them would send billed requests, so the reply ends by stating the expected cost and asking for approval.

**Request B: "find what you can, I'm out for the afternoon."** Nobody is present and no amount was named. All the unbilled work gets done, and the paid timing is left as one step ready to approve.

**Request C: "find what you can, I'm out for two hours, keep it under fifty dollars."** The amount is consent to runs up to fifty dollars, and the two hours are a limit as well. How much the runs can establish depends on the amount: a small budget reveals which way each change moves the wait and roughly how far, and the report says so.

Request C is easy to over-read. The fifty dollars funds measurement. It doesn't permit each task to become more expensive, and some latency levers do cost more money. Without a named cost limit per task, or an explicit choice of speed at any price, the limit applied is no extra cost. To allow for paid levers, state a per-task limit in the request alongside the measurement budget.